A revenue operations engineer, Sofia, improves her team's customized Sales plugin for Claude every few weeks. Emailing each new version has left reps unsure which copy is current.

Hosting on GitHub suits a plugin that keeps changing. A plugin is a folder of plain-text instruction files that bundles a role's skills and connectors, so it can live in a repository:

1. Sofia pushes the plugin folder to a repo that is set up as a marketplace.
2. Teammates add that marketplace in Claude.
3. They add the plugin from the marketplace.
4. After Sofia pushes changes, they can check for updates.

The repo has to be set up as a marketplace for teammates to add the plugin this way. For a one-time handoff, she could still send the `.plugin` file, which teammates install with `Add` › `Upload plugin` on the plugins page.